# Worked example: moving a developer off a finished project's workspace

A developer has finished work on a project, and an administrator wants her removed from that project's workspace. The Claude API's Delete Workspace Member endpoint does this. It appears in the beta organization part of the Claude API reference, under workspaces and members.

**Inputs.** The endpoint takes two string path parameters. Here `workspace_id`, the Workspace's ID, is `wrkspc_01AbCdEfGhJkLmNpQrStUvWx`, and `user_id`, the ID of the User to remove, is `user_01WxYzAbCdEfGhJkMnPqRsTu`.

**Request.** Substituting those values into `/v1/organizations/workspaces/{workspace_id}/members/{user_id}` gives the request line:

```
DELETE /v1/organizations/workspaces/wrkspc_01AbCdEfGhJkLmNpQrStUvWx/members/user_01WxYzAbCdEfGhJkMnPqRsTu
```

**Outcome A: success.** The API responds with HTTP status 200 and this body:

```json
{
  "type": "workspace_member_deleted",
  "user_id": "user_01WxYzAbCdEfGhJkMnPqRsTu",
  "workspace_id": "wrkspc_01AbCdEfGhJkLmNpQrStUvWx"
}
```

The administrator sees the ID starting with `user_` in the `user_id` field and the ID starting with `wrkspc_` in the `workspace_id` field, both matching the request path.

**Outcome B: an endpoint-specific error.** If the status is 403, the administrator opens the response body and reads `error.details.error_code`. The code that Delete Workspace Member lists for that status is `sandbox_egress_restricted`.

**Outcome C: any other failure.** The Claude API's general HTTP errors can come back from any method, including this one. An administrator who scripts the removal should therefore plan for three results: the 200 confirmation, the 403 with `sandbox_egress_restricted`, and the general errors.